**Troubleshooting the Anthropic CLI (`ant`): credentials, scopes, platforms and traces**

**Problem: a script still passes an API key or auth token as a command-line argument.**
The flags that carry credentials in argv, meaning the argument list of the command, were deprecated in version 1.27.0 (2026-08-26). That release added two alternatives that take the secret from standard input: `--api-key-stdin` for an API key and `--auth-token-stdin` for an auth token. Move the script to whichever of the two matches its credential.

**Problem: you need a login with the `org:admin` scope.**
Ask for the scope when you sign in:

```bash
ant auth login --admin
```

The `--admin` flag arrived in version 1.39.0 (2026-10-07), so an older installation needs an upgrade first.

**Problem: you want to use Claude Platform on Google Cloud and the installed CLI is older than 1.39.0.**
Support for Claude Platform on Google Cloud came in 1.39.0, the same release as `--admin`. Upgrade to that version or a later one.

**Problem: no spans from `ant` reach your tracing backend.**
A span is one recorded unit of work in an OpenTelemetry trace. Two conditions apply. First, native OpenTelemetry tracing was added in version 1.41.0 (2026-10-14). Second, tracing stays off unless one of two environment variables is set: `OTEL_EXPORTER_OTLP_ENDPOINT` or `OTEL_EXPORTER_OTLP_TRACES_ENDPOINT`. Either one is enough to start the export.

```bash
export OTEL_EXPORTER_OTLP_ENDPOINT="<your collector endpoint>"
```

Confirm that the variable is set in the environment of the process that runs `ant`.